An internal meeting-notes bot at a shipping insurer produces long outputs, and the developer wants to cap only its output tokens and request rate. He worries that the input-token cap already on that Claude workspace would be wiped unless he resends it.

Resending isn't necessary. The Rate Limits API's `POST /v1/organizations/workspaces/{workspace_id}/rate_limits/{rate_limit_id}` takes a body with a `limits` array, and any limiter type left out of the array keeps its current value:

```json
{
  "limits": [
    { "type": "requests_per_minute", "value": 600 },
    { "type": "output_tokens_per_minute", "value": 100000 }
  ]
}
```

The array needs at least one `{type, value}` entry, and no two entries may name the same limiter type. An integer of zero or more becomes the workspace's override, meaning its own value for that type. The endpoint requires Admin API credentials and isn't offered on Claude Platform on AWS.